`params._meta` is where the example `tools/list` request in the Model Context Protocol (MCP) 2026-07-28 schema places metadata about the client. `tools/list` asks a server for its tools. The example's `_meta` object holds three keys: the protocol version `"2026-07-28"`, client info with a name and version, and an empty client capabilities object.

```json
{
  "jsonrpc": "2.0",
  "id": "list-tools-example",
  "method": "tools/list",
  "params": {
    "_meta": {
      "io.modelcontextprotocol/protocolVersion": "2026-07-28",
      "io.modelcontextprotocol/clientInfo": {
        "name": "ExampleClient",
        "version": "1.0.0"
      },
      "io.modelcontextprotocol/clientCapabilities": {}
    }
  }
}
```